**I'm writing error handling for removing RBAC group members with the Claude API. Where in the response is the specific error code?**

Read `error.details.error_code` in the response body. That field holds the codes specific to the beta Remove RBAC Group Member endpoint, which removes a User from a role-based access control group in a Claude Enterprise organization. There are three: `rbac_group_grants_owner_access` (HTTP 400), `rbac_group_owner_access_unconfirmed` (HTTP 400) and `sandbox_egress_restricted` (HTTP 403). Your handler shouldn't assume those are the only failures, though. Like any method in the Claude API, this one can also return the general HTTP errors, so keep a fallback branch for responses that match none of the three codes.